**Decision guide: playbook review or generic review in review-contract**

The review-contract skill of the Legal Productivity Plugin (anthropics/knowledge-work-plugins on GitHub) needs a baseline to compare clauses against. Which baseline it uses depends on whether the organization has configured a contract review playbook.

**Is a playbook configured?** The skill searches local settings, such as `legal.local.md` or similar configuration files. A playbook should define three things:

- *Standard positions* are the organization's preferred terms for each major clause type.
- *Acceptable ranges* are terms that can be agreed to without escalation.
- *Escalation triggers* are terms that require senior counsel review or outside counsel involvement.

If a playbook is found, clauses are assessed against it.

**If no playbook is found,** the skill instructs Claude to inform the user and present two options.

- Choose playbook setup when you want the review measured against your own organization's positions. Claude is told to walk you through defining positions for key clauses.
- Choose the generic review when widely accepted commercial standards will serve as the baseline. In that case the skill requires a clear note that the review is based on general commercial standards and not on the organization's specific positions.

**What stays the same on either path?** The analysis covers at least 12 clause categories, from limitation of liability to payment terms, and records whether each clause is present, absent or unusual. The skill's warning also holds either way: it assists with legal workflows but does not provide legal advice, and qualified legal professionals should review all analysis before anyone relies on it.